Administrative and resource events are visible organization-wide, while conversation content is limited to Claude Enterprise. That split separates the two halves of the Compliance API. Organization-wide events come from the Activity Feed. Chats, files, projects, project attachments, and local and remote session transcripts come from the content endpoints, which return nothing outside Claude Enterprise data.